After a sprint closes, some findings belong in a team discussion and others are operational items to watch. A Claude Cowork user who wants that split without designing it from scratch can use `/tech-debt` and `/standup`, which are prebuilt to take a closed cycle and a channel window as input and to separate discussion themes from operational watch-fors. Both come with the Engineering plugin, whose skills also extend to postmortems, design docs, cost reviews and on-call handoffs.